**Added `goproxy.io` to `allowed_hosts`. Some requests to it still fail. Why?**

Go's hosts get special handling. In a Claude Managed Agents (beta) cloud environment with `limited` networking, Go's module services and sites accept only some `GET` and `HEAD` requests. Examples are `proxy.golang.org`, `goproxy.io`, and `go.dev`. The restriction stays in place even when you add those hosts to `allowed_hosts`, the list of hosts the sandbox may reach.

This differs from the normal rule, under which access is granted by host and the sandbox can send any request to an allowed host, including uploads. For these Go hosts, other methods aren't accepted, and even `GET` and `HEAD` are only partly accepted, which would explain failures despite your allowlist entry.